**`limit=1000` is fine for a plugin's version history. Can I use the same value on every list call?**

No, the ceiling depends on the resource. In the Claude Enterprise Plugins API, `limit` has a minimum of 1 and a default of 20 everywhere, but the maximum differs:

| List | Maximum `limit` |
| --- | --- |
| Plugins, installation settings, shares | 100 |
| Plugin versions, marketplaces | 1,000 |

A value of 1,000 suits `GET /v1/organizations/plugins/{plugin_id}/versions`, while `GET /v1/organizations/plugins` tops out at 100. Every list is ordered newest first, so the most recent entries arrive on the first page.